Version `computer_20250124` of Claude's computer use tool is a beta that pairs with the `computer-use-2025-01-24` header, required on every request. It is used with Claude Haiku 4.5, Claude Sonnet 4.5, Claude Sonnet 4, Claude Opus 4.1, and Claude Opus 4. The last four of these are retired on Anthropic-operated platforms. Retirement timing can differ elsewhere, because partner-operated platforms set their own schedules.